An engineer at a game studio is cleaning up after a level-testing agent misbehaved. She needs to archive two sessions and update the tools of a third, so she copies sample requests from the general Claude docs pages on those tasks.

Because her agent runs on a self-hosted Claude Managed Agents server, she must check the host in each copied request before running it. The requests belong at `$ANTHROPIC_BASE_URL`, the address of her own server, and not at `https://api.anthropic.com`.

The reason is the credential. Her terminal holds either the server API key, sent in the `x-api-key` header, or a single sign-on token, sent as `Authorization: Bearer $ANTHROPIC_AUTH_TOKEN`. A request addressed to `https://api.anthropic.com` would send that key or token to Anthropic. She therefore replaces the host with `$ANTHROPIC_BASE_URL` wherever a borrowed example names Anthropic's address.